Long context pricing on Claude Platform is flat for Claude 4.6 and later models, with Claude Haiku 5.5 as the exception, and for Claude Mythos Preview. These models include the full 1M token context window at standard pricing. A request of 900k tokens is therefore billed at the same per-token rate as a request of 9k tokens. Prompt caching and batch processing keep their discounts at standard rates over the whole context window, however long the request is.